"When did this scheduled task last change?" is a question that a Claude Enterprise organization cannot answer from recorded activity in the Compliance API. An edit by the user leaves no entry, and the same holds for the moment the task was first created and the moment it is deleted. An empty search result for such events is thus no evidence that the task stayed untouched. The component with this gap is the Compliance API's Activity Feed.